Teams that favor open observability tooling have two fitting partner destinations for traces from the Claude API and the Anthropic SDK. Observability built on open source describes Elastic. An open observability platform that is fully managed describes Grafana Cloud. Both take in Claude's OpenTelemetry traces, in which a trace records one request through a system and each span marks a step such as a model request or a tool use.